A platform engineer changing one of the signing clients in the Anthropic Ruby SDK computes the signature once, outside the retry loop, to save work. First attempts succeed and retried ones return 403. CLAUDE.md in `anthropics/anthropic-sdk-ruby` records that reusing a signature across retries has shipped twice as 403s. Clients that use SigV4 request signing must sign every attempt over the exact bytes sent. Enumerable and multipart bodies are materialized first for that reason, and `encode_content` passes an already-encoded body through.

He then asks why a request whose body reads from a pipe never retries at all. That behavior is deliberate: a body containing an `IO` makes the request non-retryable (`can_retry`), since pipes can't be rewound. His patch moves signing back to each attempt and leaves the `IO` rule alone.